No charge for classifier overhead is what Claude API and Enterprise users of Claude Code got by default in auto mode with release 2.1.278. Users on Bedrock, Vertex, Foundry and gateways received the same default. A billed fallback can still happen, and Claude Code warns when it does. The component behind the uncharged path is the server-side classifier, which that release made auto mode's default for all of these groups.